**Some rows in agent view have shrunk to a little `∙` dot. Those are dead, right? Do I need to start the task over?**

There's no need to start over. A `∙` in Claude Code's agent view (`claude agents`, research preview) tells you the background session's process has exited, but its conversation is saved. You can still select the row and press `Space` to peek, which shows the session's most recent output without the full transcript.

When you want to keep going, send a reply or press `Enter` on the row. Claude then restarts the session from its saved conversation. The dot describes only the process; the icon's color is what reports the state, such as green for Completed.